Kofi makes short documentaries and has sat through workshops full of other people's case studies that he never managed to connect to his own films. Before he gives time to anything about AI, he wants to know whether he will leave with something usable on the project he is editing now.

"AI Fluency for Creative Work," a Claude Academy course, is organized around that kind of application. It builds in stages, and each stage adds a tool that learners use on their own creative work. Kofi would start in the first lesson by recording his current position on AI. In the next lesson he would pick up the first analytical tool, the Creative Value Lens, which provides vocabulary for what his work is for. Later stages add further tools that he can apply to his films.